`ant profile list` shows the profiles of Claude Platform's `ant` CLI and marks the active one with an asterisk. Run it before an admin sign-in and note the marked profile:

```bash
ant profile list
ant auth login --profile admin --admin
```

The login makes `admin` the active profile, and other shells use it too. Until the switch is reversed, clients in those shells that use the active profile can run as an admin. If the earlier profile was `default`, restore it with `ant profile activate default`.